Once a Claude Code plugin's hook configuration and scripts are written, what remains is checking and documenting them. The configuration is validated by running `scripts/validate-hook-schema.sh hooks/hooks.json`, and the hooks are tried with `scripts/test-hook.sh` ahead of deployment. A test inside Claude Code using `claude --debug` follows, and a description of the hooks in the plugin's README finishes the job. This sequence forms steps six to nine of the workflow in the hook-development skill from Anthropic's plugin-dev toolkit.